**Finding the Bedrock sessions attached to a memory store**

Given one memory store, a developer may want to know which Managed Agents sessions on Amazon Bedrock have it among their resources. The beta List Sessions endpoint, `GET /anthropic/v1/sessions`, answers this by keeping only sessions that contain a `memory_store` resource pointing at that store. The value to pass is the store's own `memstore_...` identifier, and it goes in the query parameter `memory_store_id`. A session holding the resource below would match a filter on `memstore_01Wf3kQ8tZxB2mVr7HcJ4aNd`.

```json
{
  "id": "sesrsc_011CZkZB2nPq8yVxKdE4wQ1a",
  "memory_store_id": "memstore_01Wf3kQ8tZxB2mVr7HcJ4aNd",
  "type": "memory_store"
}
```